**Q: My parser looks for `input.action` to learn what Claude wants the browser to do, and it's never there. Where is the action in a browser use call?**

Calls from Claude's browser use toolset (`browser_toolset_20260801`) have no `action` field. The operation is in the block's `name`, which identifies the member tool, one of the toolset's individual operations such as `navigate` or `screenshot`. Every such `tool_use` block also carries `"toolset_name": "browser"`, and `input` contains only the parameters of that member:

```json
{
  "type": "tool_use",
  "id": "toolu_01NRLabsLyVHZPKxbKvkfSMn",
  "name": "navigate",
  "toolset_name": "browser",
  "input": { "url": "https://example.com/docs" }
}
```

Here the member is `navigate` and its input is just `url`. Change your parser to read `toolset_name` and `name` from the block, then pass `input` to the matching handler.